Five different colleagues have sent Devon the same private message this week, each asking how to get started with Claude Code. He keeps pasting one reply from his notes app, and nobody else benefits from it.

The Claude Code champion kit, Anthropic's guide for engineers who help their teams adopt the tool, recommends a dedicated channel for this. Devon creates `#claude-code`, or opens a recurring thread in a channel that already exists if a new one feels like too much. He pins two things: the link to the Claude Code Quickstart and one strong example. From then on he answers questions in public, so each reply also helps everyone who is watching. The kit estimates about five minutes for setup, after which the effort is ambient.